**Diagnosing a 400 on a project-filtered session request**

A 400 from the Claude Compliance API when listing Claude Enterprise remote sessions by project (new projects experience) can come from one of three mistakes. The call may span more than one organization; if your key has access to several, restrict `organization_ids[]` to the project's `organization_uuid` and nothing else. It may also include `user_ids[]`, which is incompatible with project filtering. Or the selected projects may together exceed 5,000 sessions. All three rules govern `project_ids[]` on `GET /v1/compliance/apps/sessions/remote`.